**Comparison: three groups of tools in the Better Stack plugin for Claude**

The marketplace listing of the Better Stack plugin for Claude names a set of tools, meaning the actions that the plugin gives Claude. The table compares three groups of them by the form of their names. The grouping is a study aid and covers only part of the list.

| Group | Names starting with `create_` | Other names |
|---|---|---|
| Incidents | `create_incident`, `create_incident_comment` | `acknowledge_incident`, `available_incident_escalation_policies` |
| Monitors, heartbeats, metric expressions, error issues and releases | `create_monitor`, `create_heartbeat`, `create_metric_expression`, `create_error_issue`, `create_release` | None in this group |
| Applications, clusters, cloud connections and team roles | `create_application`, `create_cloud_connection` | `application`, `applications`, `clusters`, `change_team_member_role` |

**Incidents.** Half of the four incident names refer to creating something, either an incident or a comment on one. The remaining two refer to acknowledging an incident and to the escalation policies that are available.

**Monitors through releases.** All five names in the second row share the `create_` prefix, and each refers to a different object: a monitor, a heartbeat, a metric expression, an error issue or a release.

**Applications through team roles.** The third row is the most mixed. Three of its names are bare nouns (`application`, `applications` and `clusters`), two refer to creating an application or a cloud connection, and `change_team_member_role` refers to changing the role of a team member.